In round two of a run on a number theory conjecture, a worker reports that the key step is a known unsolved problem. The retired teacher who posed it assumes the effort will now wind down. The plan brief of `/math-proof:siege`, the multi-agent skill in Anthropic's math-proof plugin, instructs otherwise. A verdict that a question is "established: open", or that the goal is beyond the state of the art, is not final, and later rounds must not inherit it as settled. The judge sub-agent, which writes each round's questions for the workers, is told to reopen the question and aim attempt queries directly at it. An attempt query is one whose first line is `kind: attempt` and which tries to prove the question, refute it, or reduce it to something strictly easier.